**If I share my Claude skill with our channel leads, can they rewrite it? I'm worried we'll end up with five versions of my process.**

They can't edit it, because a shared skill in Claude is view-only. Your team runs the process as you wrote it. A skill packages your process, such as the steps you follow for a launch design, so teammates like channel leads can run it on their own launch work and get results in the same format. Sharing is available on Team and Enterprise plans, unless skill sharing is off for your organization. Each person you share the skill with turns it on before using it for the first time.